**All my other mod hooks are async arrow functions with `await next(e)`. Can I write `turn.step` the same way?**

No. In Claude Code, `turn.step` fires before each model request and the event streams, so the hook has to be an async generator (`async function*`). Inside it, `yield* next(e)` forwards the response piece by piece and evaluates to the finished result:

```javascript
on('turn.step', async function* ($, e, next) {
  const result = yield* next(e)
  if (result.usage) {
    $.ui.log('cache read ' + result.usage.cache_read_input_tokens + ' · wrote ' + result.usage.cache_creation_input_tokens)
  }
  return result
})
```

After each request, this logs the tokens read from and written to the prompt cache. The `if` skips results that report no token counts. Claude's response still streams to the screen normally, and returning `result` unchanged lets the turn continue.